A backend developer marks the newest message for reuse on every pass of her Python agent loop on the Claude API, and the old markers pile up in the saved conversation. The `run_task()` loop in the Claude Cookbook's latency optimization guide avoids this when it uses prompt caching, which stops the same prefix from being reprocessed.

It caches the system prompt and sets cache breakpoints on the last content block of the first user turn and of the newest one. The breakpoints go on a copy, so the stored history never carries an old one.

```python
system = [cached({"type": "text", "text": prompt})]
...
messages = list(history)
for k in {0, len(messages) - 1}:
    *before, last = messages[k]["content"]
    messages[k] = {"role": "user", "content": [*before, cached(last)]}
```

Here `cached()` is the notebook's own helper for marking a block. She sends `messages` with each request and keeps appending to `history`.